An operations manager at a mid-sized firm has started using Claude for daily work. Much of the information her team depends on sits in another vendor's software, and she wants to know whether Claude can reach it at all.

If that software is an Intapp Celeste product, the answer is on the Claude Marketplace. Intapp Celeste is listed there as a connector, meaning a link that gives Claude access to Intapp Celeste products. The listing's tagline reads: "Securely, compliantly access Intapp Celeste products". The words "securely" and "compliantly" are the listing's own description of the access it offers.

To set it up, she opens the page at https://claude.com/marketplace/plugins/intapp-celeste and selects "Add to Claude", which opens in a new tab.